At 3 a.m. an on-call agent is told that a PagerDuty incident has opened. Its builder, a reliability engineer named Aisha, assumed that being notified of an outage would let the agent restart the affected service without any further permission check.

That assumption is wrong under SEP-3415, the Model Context Protocol (MCP) Events extension proposal created 2026-10-05. The extension lets an MCP client subscribe to upstream occurrences so an agent can react while the user is away, but receipt of an event does NOT constitute authorization to act. Whatever the agent does in response, such as calling a tool, goes through normal MCP authorization, and receiving the event grants no privilege.

For Aisha, the restart is an ordinary tool call. It succeeds only if normal MCP authorization allows that call, regardless of the incident that prompted it.